**Q: I reviewed a PR and asked for a different overall design. PR Steward answered my comment but changed no code. Why?**

That's expected behavior. When a person leaves a review comment on a GitHub pull request that PR Steward is watching, PR Steward attempts small, specific changes and replies to the comment. When the request is large or about the design, it can reply without pushing anything. Your comment was about design, so a reply with no commit fits. A narrow request that points at one concrete change is the kind that it tries to implement. PR Steward is in public beta on Claude Team and Enterprise plans.